A small startup that builds a sales-call analysis tool set a spending cap for its Claude usage. After a big background run over thousands of transcripts, the developer notices that the total landed a little above the cap and suspects a billing bug.

The run used the Message Batches API, the Claude Platform feature that processes many Messages API requests asynchronously at 50 percent of standard prices. Because of high throughput and concurrent processing, Message Batches might go slightly over the spend limit configured in the Claude Console for the Workspace. A small overage is thus known behavior for batches.

If the startup has a firm budget figure, the developer can set the Workspace spend limit in the Claude Console somewhat below that figure, leaving room for a slight overshoot on batch runs.